The `time_bucket_width` setting splits a report into periods, and each period gets its own row. Java and PHP spell it `timeBucketWidth`, while C# and Go use `TimeBucketWidth`. In Claude Platform's Usage and Cost Analytics API (beta header `analytics-usage-cost-2026-08-24`), a project can therefore appear several times with the same ID and the same tag value. Grouping by another dimension has a similar effect, with one row for each combination.